**Plugins and the prompt cache in Claude Code**

Every message in Claude Code is a new API request that carries the full context. Prompt caching matches the start of that request, called the prefix, against content the API recently processed, so only the changed part is fully processed. Enabling or disabling a plugin can change the request, and the cost depends on the types of component the plugin provides.

Six component types never invalidate the cache: skills, commands, agents, hooks, monitors and themes. Claude Code places their content after the existing conversation. The next request pays for the added content, and everything ahead of it is still read from the cache.

A plugin that provides MCP servers is treated like any other MCP server change, under the rules for connecting or removing a server. When tool search defers the session's MCP tools, which is the default on supported models, the cached content is undisturbed. When tools load upfront, adding a definition or removing one on purpose invalidates the cache. A code intelligence plugin, once enabled, gives Claude the LSP tool.

Changes made in the `/plugin` menu are applied by `/reload-plugins`, which Claude Code runs when the menu closes. Whatever the change costs arrives on the first turn after it applies. If the reload would force a full re-read of the conversation, Claude Code warns and leaves the reload unapplied. `/reload-plugins --force` overrides that stop.

Disabling a plugin that was enabled earlier in the same session makes Claude Code restore the previous request shape. Provided the older prefix is still within its cache lifetime, the next request reads that earlier cache entry and nothing has to be rebuilt.